**Prompt evaluations as a source of examples for Claude prompts**

Prompt evaluations produce scored outputs, and the highest-scoring ones make good examples for a Claude prompt. In a Prompt Evaluation Report, each row might give a test case (a meal plan request, for instance), its criteria, Claude's output and a score. Find the responses that scored 10, or the highest score available, and add those input/output pairs to the prompt as examples. This helps Claude understand what "perfect" output looks like for that specific use case.